The `authorization_token` field of a `github_repository` resource must have access to the repository whenever a Claude Managed Agents (beta) session loads skills from a private one. It follows the personal access token flow used for any repository mount. Java and PHP name the field `authorizationToken`, and C# and Go name it `AuthorizationToken`. A Python resource entry sets it like this:

```python
{
    "type": "github_repository",
    "url": "https://github.com/org/repo",
    "authorization_token": "ghp_your_github_token",
}
```